# Plan review: a cutover that ends ZDR too early

An engineer at a platform that offers Enterprise Frontier Safeguards (EFS) on Claude Platform submits this plan for a customer whose `storage` feature reads `inactive` and whose EFS status reads `pending`:

> a. Remove the customer's mark and mark them again.
> b. Route their requests to the EFS workspace.
> c. Tell the Anthropic account team afterward.

**The diagnosis.** The mark records that the platform found the customer eligible. This one was made while the platform had only the zero data retention (ZDR) terms. Such a mark leaves `storage` at `inactive`, and the status can remain `pending`, so marking again is the right idea. Had the cause been anything else, the answer would be to ask the account team, or the Anthropic sales team for a platform without one.

**Problem 1: two prerequisites are missing.** The platform has to finish setting up its organization, EFS terms included. It then needs the account team to confirm that this customer can be marked for EFS. Item c belongs near the top, and work stops until the answer arrives, because everything after it ends the customer's ZDR.

**Problem 2: live requests are ignored.** Before the mark comes off, the customer's ZDR requests move to 30-day retention or are paused.

**Problem 3: item b skips approval.** Requests move to a workspace with EFS on only after Anthropic approves the user profile.

**Revised plan**

1. Finish organization setup, including the EFS terms.
2. Get the account team's confirmation, and wait for it.
3. Switch the ZDR requests to 30-day retention, or pause them.
4. Remove the mark.
5. Mark the customer again.
6. Check the status, and move requests once the user profile is approved.